A dashboard that labels a Claude Enterprise member "unlimited" after fetching a limit by ID may be wrong. On the configured row that `GET /v1/organizations/spend_limits/{id}` returns, a null value signals nothing more than the absence of a numeric limit. The reliable answer is in the member's effective row, which holds the limit that actually applies to them: null there means no spend limit at all, and `"0"` restricts the member to their plan's included usage. The Spend Limits API field that carries these values is the nullable `amount`.